**We're still deciding how to give our services identities. The shortlist is SPIRE, a commercial SPIFFE product, Okta, or just leaning on the Kubernetes clusters we host. Would any of these shut us out of federated access to Claude?**

None is ruled out. SPIFFE (including SPIRE), Okta and self-managed Kubernetes clusters can all be federated to the Claude API through Workload Identity Federation (WIF), which accepts short-lived tokens from your own identity provider. What gets federated differs:

- **SPIFFE or SPIRE:** JWT-SVIDs, which are signed JSON Web Tokens.
- **Okta:** service application identities.
- **Self-managed Kubernetes:** projected service account tokens.

Check one condition on the commercial SPIFFE product. It must emit OIDC-compatible JWT-SVIDs and populate `iss` and `iat`, which Anthropic requires and the JWT-SVID spec does not mandate.